Lloyd is a plugin made by The L Suite and listed in the Claude marketplace. It provides insights from in-house counsel, drawing on the collective knowledge of The L Suite community. Access is restricted: the plugin is for members of The L Suite only. Its marketplace tagline reads "Inhouse counsel insights for members of The L Suite".